**FreshTrak: A Timeline**

FreshTrak is the platform built by Mid-Ohio Food Collective. The intervals below are counted back from Anthropic's case study on the organization.

**Seventeen years earlier.** The first iteration of FreshTrak appeared, built by Mark Mollenkopf, the Director of Software Engineering. It grew into the system on the pantry side of the desk, recording visits so that each neighbor, meaning a person seeking help, is welcomed consistently and never has to repeat information already given.

**Almost a decade of backlog.** Mollenkopf and Chief Innovation Officer Nick Davis spent those years dot voting on ideas. Limits of time, money and knowledge let them pursue only a fraction, and Mollenkopf said hundreds sit "rolled up in cardboard tubes in the corner of my office." The largest unbuilt idea was taking the platform to other food banks at scale. Each one is a separate organization, and each state regulates federal food programs like TEFAP and CSFP in its own way, so every deployment required hand adaptation.

**The final six months.** After engineers tried several AI tools, most of the organization settled on Claude. The choice turned on a state-rules problem: Claude Code received the whole codebase and a new state's regulations and returned a working, tested implementation that respected the platform's existing construction.

**At the time of the case study.** FreshTrak had been rebuilt with Claude from a check-in system into a platform for neighbors themselves. Its mobile app, then due "this fall," covers finding food, creating a profile, reserving visits at participating pantries, nutrition guidance, healthy recipes, health referrals and other assistance a person qualifies for. The platform ran at some 2,500 pantries, soup kitchens, shelters and food banks, served 35,000 families on an average day (over 12.5 million household visits annually), and had recorded 68 million visits.